**Q: If a federation rule has no `audience` set, I take it any `aud` value in the token is accepted?**

No, an audience check still happens. In the `anthropic_federation_rules` data source of the Anthropic Terraform provider, `match.audience` is a String matched exactly against the `aud` claim of the verified JWT (JSON Web Token). When the field is omitted, the JWT's `aud` must still equal Anthropic's expected audience for the issuer.

Setting `match.audience` overrides that default, so the token is compared with the rule's value instead. If the `aud` claim is an array, an exact match on any element counts. Like the other populated fields under `match`, it must pass for the rule to apply.